**Two assumptions that depend on the platform**

"Workspaces limit who has access" and "every security setting exists with the same default" are both worth verifying before you deploy Claude Managed Agents (beta). The first needs checking against Google Cloud IAM access if you run on Claude Models on Google Cloud (Anthropic managed). The second does not hold on Amazon Bedrock, where certain settings are missing or default differently. AWS describes what you secure there in "Security and IAM roles for Claude Managed Agents".